**I use `tool_result_max_chars` for chats in the Claude Compliance API. Same parameter for getting longer "Text from file" entries in remote sessions?**

No, the name and the unit both differ. Those entries hold connector text that Claude passed through a file, something that happens in some Claude Enterprise organizations. In a remote session transcript, each entry is truncated to 10,000 bytes by default, and you request more with `tool_result_max_bytes=-1`:

```bash
curl --fail-with-body -sS -G \
  "https://api.anthropic.com/v1/compliance/apps/sessions/remote/cse_01WpQrStUvXyZaBcDeFgHjK6/messages" \
  -H "x-api-key: $ANTHROPIC_COMPLIANCE_ACCESS_KEY" \
  -H "anthropic-version: 2026-10-21" \
  --data-urlencode "tool_result_max_bytes=-1"
```

Chat messages count characters instead: their default is 10,000 characters, controlled by `tool_result_max_chars`.